Advice about a broken script still leaves someone to open the file and make the correction. Claude Platform offers a more direct route, in which a model such as claude-sonnet-5-6 looks at the file, modifies it or creates a new one. This works for source code and for other text documents that need debugging, fixing or improvement. The feature that provides this hands-on file access is the text editor tool, whose schema is defined by Anthropic.